**What's inside auto_raise when it isn't null?**

*A few rows in our Claude Enterprise spend limits report have an `auto_raise` object. What am I looking at?*

In responses from the beta Claude API endpoint `GET /v1/organizations/spend_limits/effective` (List Effective Spend Limits), `auto_raise` is non-null only when `source` is the member's own per-user limit and that limit has an automatic raise. It holds three fields. `expires_at` is an RFC 3339 datetime such as `"2019-12-27T18:11:19.117Z"`, marking the start of the limit's next period; it can be in the past, since the raised amount stays until Anthropic reverts it some time later. `reverts_to` describes what the revert does. `spend_limit_increase_request_id` is the tagged ID (`slir_...`) of the increase request whose automatic approval set the limit. Claude Console organizations are not supported by this endpoint.